Ten leads is the most that the Apollo plugin's `/apollo:prospect` skill enriches in one call; with more than 10, it batches them across several calls. For every person it sends `first_name`, `last_name` and `domain`, with `reveal_personal_emails` set to `true`. The user is first told the exact credit cost. The tool doing this lead enrichment, in Claude Code or Cowork, is `mcp__claude_ai_Apollo_MCP__apollo_people_bulk_match`.